Before a veloVI model is trained to estimate RNA velocity, the data is filtered and normalized with `min_shared_counts=20` and the chosen `n_top_genes`. Moments follow, with `n_pcs=30` and `n_neighbors=30`, because certain visualizations depend on them. The spliced and unspliced layers are then passed to `scvi.model.VELOVI.setup_anndata`, and training runs with `max_epochs` and early stopping. In the scvi-tools skill of Anthropic's bio-research plugin, these are the opening steps of the veloVI reference's `run_velocity_analysis` function.

```python
scv.pp.filter_and_normalize(adata, min_shared_counts=20, n_top_genes=n_top_genes)
scv.pp.moments(adata, n_pcs=30, n_neighbors=30)
scvi.model.VELOVI.setup_anndata(adata, spliced_layer=spliced_layer, unspliced_layer=unspliced_layer)
model = scvi.model.VELOVI(adata)
model.train(max_epochs=max_epochs, early_stopping=True)
```